One answer that you give while linking a cloud account can't be edited by you later, so settle it in advance. After verification access is granted and before the link is verified, Anthropic's Verification Portal can ask about the purpose of an AWS account or a Google Cloud project. Revising your reply afterward takes Anthropic support. This is the account-use question, and its options are **Internal use**, for your own team's work, and **Customer use**, for products that people outside your business use.